A join between Security posture results and effective settings in Claude Platform's Compliance API has to tolerate three cases: a control that reads no setting and so has `null` as its key, a key with no match, and two controls sharing a key. The join is how code should compare values, and both sides must come from one organization. It matches an effective settings entry's `name` against the control's `setting_name`.